A new accounts clerk sometimes holds a payment's transaction hash and sometimes only a bill number. He asks his supervisor whether he must learn two different procedures.

With the `tres-invoice-bill-matching` skill from the TRES Finance plugin for Claude Code, he learns one. The flow is the same whether the user starts from a transaction hash or from an invoice or bill ID. It has seven conversational steps:

1. Verify the ERP (the connected accounting system).
2. Identify the input.
3. Fetch and suggest matches.
4. The user picks.
5. Configure the payment account and fiat.
6. Confirm and apply.
7. Loop.

The skill also tells Claude to stay terse: show numbered options, capture the user's pick and move on. The clerk can expect short lists to choose from rather than long explanations.